A threat hunter keeps a list of suspicious values and wants to compare event data against it. His automation also has to repeat a step for each result and branch depending on what turns up.

The CrowdStrike Falcon Fusion plugin, listed in the Claude marketplace, handles three things that fit. It supports schemaless event queries using CQL/FQL, the query languages its listing names for them. It supports loop and conditional patterns, which cover repeating a step and branching within a Falcon Fusion workflow. It also handles Falcon Next-Gen SIEM lookup files for threat hunting enrichment via CQL `match()` queries. Lookup file management is one of the plugin's five specialized skills, alongside orchestration, authoring, deployment and execution. He starts by describing the workflow he wants in natural language.